"Building agents: When to fold subagents into your main agent loop," Anthropic's October 22, 2026 article, lists five failure modes of team-by-team multi-agent designs in large organizations. Context management loses details in the back and forth between agents. Subagent sprawl leaves hundreds of overlapping subagents with no enforced standards and no specific owner. The "Frankenprompt" forms when every team adds a sentence to the system prompt, causing conflicting rules and no consistent voice. Unvetted, overly localized evals have no owner for the whole set, so leadership decides on watered-down scores. Architectural complexity also adds latency.